**Same agent, two environments. One creates sessions fine, the other gives a 400. The MCP server is definitely up. What differs?**

Compare their networking settings. When Claude Managed Agents (beta) creates a session, it checks the host of every MCP (Model Context Protocol) server declared on the agent against the environment's networking. If the environment uses `limited` networking and a host is absent from `allowed_hosts`, creation fails with a 400 error.

The server being up has no bearing on this, because session creation doesn't test connectivity. For an agent declaring `https://api.githubcopilot.com/mcp/`, the host that must be allowed is `api.githubcopilot.com`. Add it to `allowed_hosts` (Java, PHP: `allowedHosts`; C#, Go: `AllowedHosts`), or set `allow_mcp_servers` to `true` in that environment's networking to turn the check off.